# The anatomy of `matter.md`

In the product-legal plugin of Anthropic's claude-for-legal repository, the matter-workspace skill gives every matter (one client engagement) a file called `matter.md`, written from a fixed template.

The file opens with a work-product header. Its content follows the `## Outputs` section of the plugin config and differs by role, with the role found under `## Who's using this` in the practice-level CLAUDE.md. The title and four fields come next:

```markdown
# Matter: [Client] — [short description]

**Slug:** [slug]
**Opened:** [YYYY-MM-DD]
**Status:** active
**Confidentiality:** [standard / heightened / clean-team]
```

Six sections make up the body. Parties names the client and the counterparty or counterparties. Matter type holds one choice from vendor MSA, customer agreement, NDA, SaaS subscription, amendment, renewal, or other, together with a one-line rationale. Key facts runs to 2–5 sentences covering what the matter is about, who the stakeholders are, what is at stake, and what makes it different from the default playbook. Matter-specific overrides lists departures from the practice-level playbook. Related matters gives the slug of each connected matter with one line on why it is related.

The last section, Notes on confidentiality, expands on the Confidentiality field at the top. For a matter marked heightened or clean-team, it describes why that level applies and who may see the matter files. It also records whether cross-matter context, meaning reading files across matter folders, is permissible for this matter even if the setting is globally on.